**Briefing: how company policy shapes an invention screen**

*For teams that submit inventions to the `/ip-legal:invention-intake` skill in the ip-legal plugin of Anthropic's claude-for-legal repository.*

The technical merits of a disclosure are only part of what the skill weighs. It also reads the practice profile, a file describing the company's IP practice, and takes four inputs from it.

**Technology areas of interest.** These are the fields where the company files and where it does not. According to the skill, an invention that lands outside them is often a decline, even if it came through the technical screen clean.

**Filing budget posture.** This input shapes the recommendation in the output. The skill names three postures: aggressive, which means filing everything that passes the screen; selective, which means filing the best few; and minimal, which means filing only what the business needs to protect.

**Patent filing strategy.** The strategic-value bar depends on this input. A company may be offensive, building an assertion portfolio, or defensive, filing to protect freedom to operate. The skill also recognizes hybrid and licensing-revenue strategies.

**Approval chain.** The last input names people. It says who signs off on a decision to file and to whom the invention is routed if it passes the screen.

The result remains a first-pass screen. The skill never concludes that an invention is patentable, and it leaves uncertain questions to a registered patent attorney or agent.